`web_search_tool_result` is an example of the tool-specific result block that a Claude API server tool (one Anthropic runs) produces. It follows its `server_tool_use` block in the same assistant turn and is paired with it through `tool_use_id`. One exception affects timing: if Claude called a client tool in parallel, the response ends with `stop_reason: "tool_use"` and has no server result, which arrives only after the client `tool_result` blocks are returned.